`Label`, `Asset`, `Asset name` and `Zone` are columns in the machine table of the floor layout in Anthropic's claude-for-manufacturing plugin. `Label` is copied verbatim from the drawing, with `?` appended when the read mark is `unsure`. `Asset` is the asset key verbatim from the data, or `-` when unmapped. `Asset name` is the asset's own spelling in the data, so both spellings stay visible. `Zone` has to be a zone named in the `Zones` header line.

```
| Puma 7 | DOOSAN-PUMA-07 | Doosan Puma 7 | 0.27,0.64,0.16,0.22 | Cell C | clear | confirmed | 2026-11-10 |
```